**Q: If I add Jotform's Survey Builder plugin to Claude, it works through my own Jotform account and the forms I already have access to, correct?**

Yes, that is how it is set up. The Survey Builder plugin for Claude connects to `mcp.jotform.com`, and the user connects a Jotform account to it. Once the account is connected, the plugin works with the forms that the user can access. So the starting step is linking the Jotform account, and the working set is the forms available to that user. The address to recognize for the connection is `mcp.jotform.com`, which the Claude marketplace listing names for Survey Builder.